**Q: Roughly how long does Zoom Scribe take on an uploaded video? Any real numbers I can promise the team?**

There are real numbers, but they are not ones to promise. The Scribe runbook in the partner-built Zoom plugin for Claude reports hosted timings observed from its deployed sample. A ~17.2 MB MP4 completed in ~26s, a ~38.6 MB MP4 completed in ~26-37s, and a ~59.2 MB MP4 completed in ~32-34s on the backend. Some of the ~59.2 MB requests still surfaced as a frontend `504` even though the backend later completed with `200`. The runbook says to treat these figures as "deployment observations, not hard API guarantees."